**The `resource` claim in Claude-issued assertions**

`resource` identifies the MCP server that an access token is for. It is a claim in the identity assertion, the signed JWT of Enterprise Managed Auth for Claude connectors (Team and Enterprise plans). When Claude issues the assertion, it copies the `resource` value from the server's Protected Resource Metadata. Claude falls back to the origin of the server's URL in three situations: it can't fetch the metadata, the value has a query, or the value names another server. If the developer doesn't publish that origin, the assertion fails the Resource check at the authorization server.